**From asking for a format to enforcing it**

An extraction service calls the Claude API for a few fields, and then strips an introductory sentence and parses the remaining text. A prompt can describe the wanted format, but this service needs the format enforced. Both symptoms, the preamble and the parsing step, point to one feature: structured outputs. It holds the answer to a schema, which makes it the latency lever for cases where free text would carry a lead-in or need parsing. Keep that schema fixed between requests, because each new or altered one waits once for compilation.